A QA engineer has planted one dummy add-in manifest in a test folder for Excel and wonders whether that is enough to test the cleanup script in the claude-for-msft-365-install plugin.

It is not. The plugin's `verify` skill, which tests the macOS scripts against a fake `$HOME` sandbox, says to seed at least two add-in IDs across two Office apps, and to write them in mixed upper and lowercase.

According to the skill, both properties have caught real bugs. One was a cross-app blast radius. The other was a case-sensitive glob, a filename pattern, that reported "already clear" and sent admins to a folder-wide wipe.

Her single Excel manifest covers neither property, so she adds a second ID in another app's `Data/Documents/wef` folder, such as Word's, and makes sure the IDs mix upper and lowercase.